At an architecture firm, the project leads use a cost-estimating tool from Word and Excel, but the interns have no use for it. Mei, the firm's Primary Owner, wants it gone for the interns only.

Members sign in to the Claude for Microsoft 365 add-in through the Enterprise Admin Console, where the tool is set up as an MCP server. Mei opens the interns group's permission policy and sets a server list that leaves the estimating server out. This withholds it from that group in both the add-in and Claude Desktop.

Overlapping groups are the exception. An intern who also belongs to a group whose policy selects the server keeps it, unless a tool rule removes it from the add-in. A tool rule in a group's policy takes the server out of the add-in for every member of that group, even if another of their groups selects it without a rule.